Step OC-6, "Final Confirmation", of the `tres-wallets-upload` skill (TRES Finance plugin for Claude Code) starts when Claude receives `TRES_WALLET_UPLOAD_CONFIRMED:`. Claude parses the JSON payload and presents a plain-text summary by network, such as:

```
About to upload N wallets to Tres Finance:
- 3 ETHEREUM wallets
- 2 SOLANA wallets
- 1 TEZOS wallet (will update existing)

Shall I proceed?
```

It then waits for explicit confirmation from the user, "yes", "confirm" or "go ahead", before anything is uploaded.